Neither an eligibility check nor an eligibility mark is required of every Claude Platform application that uses Enterprise Frontier Safeguards (EFS). A developer who holds the key and bucket, and whose answer to the question about end users is No, leaves both steps out. That developer follows the whole-application path instead, getting a single user profile approved for the full application and sending its ID on each request.